# Choosing a Starting Example for Zoom RTMS and AI

The file `ai-integration.md`, in the RTMS skill of the partner-built Zoom plugin (anthropics/knowledge-work-plugins), collects patterns that link Zoom RTMS to AI services for transcription, analysis and meeting assistants. The examples work with meetings, webinars and Video SDK sessions alike, so the choice turns on the input and the output.

**To transcribe audio, start from a transcription example.** The Deepgram, AssemblyAI and Whisper examples request the same format from the `@zoom/rtms` client:

```javascript
client.setAudioParams({
  codec: 1,          // L16 (PCM)
  sampleRate: 1,     // 16kHz
  channel: 1         // Mono
});
```

Only the Deepgram example adds `dataOpt: 1`, for the mixed stream.

**To stream audio to an external service,** use Deepgram or AssemblyAI, which receive each buffer as it arrives.

**To transcribe locally,** use the Whisper example and accept batches in place of streaming. It loads `new Whisper("base.en")` from `whisper-node` and appends incoming audio with `Buffer.concat`. Once the buffer's length reaches `BUFFER_SIZE = 16000 * 10`, a value commented as 10 seconds at 16kHz, it calls `whisper.transcribe(audioBuffer)` and empties the buffer with `Buffer.alloc(0)`.

**To produce summaries,** use the OpenAI example, which works from `onTranscriptData` and not from audio. It decodes each segment with `buffer.toString('utf8')`, takes the speaker from `metadata.userName`, records `new Date(timestamp)`, and assembles `speaker: text` lines. Every 5 minutes (`5 * 60 * 1000` ms, via `setInterval`) it sends the whole transcript to `openai.chat.completions.create` with `model: "gpt-4"` for key points, decisions and action items. The call is skipped when nothing has been collected.